**Prompt caching breakpoints: four per Messages API request**

Prompt caching in the Claude Messages API allows four cache breakpoints in a single request. A breakpoint is a `cache_control` field placed on a tool definition or a content block. A research assistant backed by a document knowledge base can assign them like this:

1. The last tool definition, covering all tools.
2. The reusable system instructions.
3. The RAG context, meaning the knowledge base documents.
4. The final user message, covering the conversation history.

Each of these four parts of the prompt then has a cache segment of its own.